**Python SDK 1.12.0 and TypeScript SDK 0.132.0: browser and computer use classes**

Python SDK 1.12.0 and TypeScript SDK 0.132.0 introduced beta classes for the browser use tool and the computer use tool on October 7, 2026. You pick one, subclass it, and implement one method per tool on top of browser or desktop automation that you provide. Three jobs then fall to the SDK: running the tool loop, applying the URL and file policies that you set for the browser, and running your approval callback.